**Decision Guide: Build Your Review Positions Now or Skip Them?**

Part 2 of the cold-start interview in the employment-legal plugin (Anthropic's claude-for-legal repository) covers review triggers, meaning the circumstances in which legal looks at a hire or a termination. It opens with a choice.

**Build positions now if you plan to use the review skills.** The offer puts the time at about 3-4 minutes. Afterward hiring-review, termination-review and policy-drafting know your stance and fallbacks instead of generic ones.

**Skip if you only want to try the other commands.** The review skills then run on defaults and tell you when they reach a position you have not set.

If you go ahead, the route depends on what you have.

*Does your team or department keep a shared playbook, escalation matrix or delegation-of-authority policy?* Paste or link it. The skill instructs Claude to adopt it as the baseline and to ask about your personal overrides separately.

*Do you have a termination checklist, severance template, offer-letter template or review-trigger playbook?* Share it, and triggers and escalation points are extracted from it.

*Nothing to share?* Expect these questions:

- When does legal see an offer (every offer, only exec, only with restrictive covenants, never), and what is in the standard offer letter?
- When does legal see a termination (every one, performance only, reductions in force only)?
- Is standard severance a formula, discretionary, or none, and is a release required always or only above some severance amount?
- What makes a termination high-risk?

For the last question the skill lists a recent complaint (harassment, discrimination, whistleblower), a recent return from protected leave, protected class paired with thin documentation, and anything else that has caused you trouble before. These flags feed /termination-review, which checks each future termination memo against them before it concludes.